**The `claude` command on a Claude Desktop SSH remote machine**

The `claude` command may not be found in a terminal on a machine that Claude Desktop uses for SSH sessions. Desktop installs Claude Code on the remote machine, but that installation isn't on your `PATH`. If the terminal doesn't find `claude`, install Claude Code on the remote machine first. You can then install a plugin there, which is a way to make a plugin's hooks run in SSH sessions.